**Briefing: Anthropic's Webinar on Claude Code in Financial Services**

"Claude Code in Financial Services: From Analyzing Data to Modernizing Legacy Systems" is an Anthropic webinar that is available on demand. Anthropic's technical leaders present it together with the company's internal finance team, and Anthropic describes the session as a deep dive into how Claude Code transforms development workflows in financial services.

*Speakers.* The webinar features three people from Anthropic:

- Janak Sevak, Applied AI
- Dante Delemos, Financial Services
- Aaron Slodowitz, Finance and Strategy

*Demonstrations.* Part of the session consists of live demonstrations of real-world applications. They include how to analyze massive trading datasets, how to create forecasts, and how to migrate legacy systems written in the COBOL programming language to the cloud. According to Anthropic, these demonstrations are real examples in which Claude Code tackles complex financial datasets and system architectures, and they come with quantified improvements in two areas: migration speed and code efficiency.

*Guidance.* Alongside the demonstrations, Anthropic says the webinar passes on proven best practices from major banks. It also promises actionable guidance toward two goals, which are achieving faster migrations and reducing the overhead of manual code review. Migration speed therefore appears twice in Anthropic's account of the session, once as a goal of the guidance and once as a measure that the demonstrations quantify.